**`CLAUDE_*`, `ANTHROPIC_*` and `DISABLE_*` variables in SSH and WSL sessions**

Claude Desktop v4.29.0 (2026-10-27) changed which `CLAUDE_*`, `ANTHROPIC_*` and `DISABLE_*` variables Code's SSH and WSL sessions take from the computer's environment. Most settings, on/off values and numbers still go through to the session. Most other text, such as a cloud provider's key or base URL, goes through only if it is saved under Environment variables.